**Q: I want to badge "thinking-capable" Claude models in my UI. If thinking can be disabled, the model must have thinking, so I'll key off `thinking.types.disabled.supported`. Sound right?**

That logic would mislabel models in both directions. In Claude's Models API, the flag only says whether `thinking: {type: "disabled"}`, the setting that turns thinking off, is accepted. A model with no thinking support at all reports `true`, so it would wrongly earn your badge.

A `false` doesn't mean thinking is absent either. It means the model rejects `"disabled"` with a 400 error. Claude Sonnet 5.5 reports `thinking.types.disabled.supported` as `false`, and it reports `thinking.types.between_tools.supported` as `true`, meaning it accepts the setting that turns off up-front thinking. Use the flag to decide whether to offer an off switch.